The founder of a small logistics firm is weighing a second warehouse. She wants the money questions and the staffing questions each handled by a specialist, with both answers landing in one report, and she asks her engineer whether a single prompt can divide work that way.

Her engineer points to the `strategic-brief` command in the chief of staff agent example of Anthropic's claude-cookbooks repository. The command tells Claude to work with two subagents, meaning helper agents that each have their own specialty:

```markdown
Coordinate with both the financial-analyst and recruiter subagents to provide:
```

Two headings in the command then assign the work by name. The heading `## Financial Analysis (via financial-analyst)` sends the financial part to `financial-analyst`, and `## Talent Perspective (via recruiter)` sends the people part to `recruiter`. For her warehouse question, cost and payback would go to the first subagent, and hiring implications would go to the second.